Ingrid works from trains, on a remote machine with no display, and her connection drops for a second now and then. MCP servers in Claude Code sometimes came up without their tools, and signing in to one tried to open a browser that did not exist.

Claude Code 2.1.191 (June 24, 2026) improved each of these. Capability discovery, the requests that ask a server what it offers (`tools/list`, `prompts/list` and `resources/list`), began retrying transient network errors with short backoff. For MCP OAuth, discovery and token requests started retrying once after a transient network error. In headless environments, MCP OAuth began skipping the browser popup and going straight to the paste-the-URL prompt.

Ingrid updates to 2.1.191 or later. The retries apply to transient network errors, and the OAuth requests get a single retry.